**`BaseTransport` subclasses and other middleware under `anthropic` 1.x**

A subclass of `httpx.BaseTransport` used with version 1.x of the `anthropic` Python SDK for the Claude API has to be re-based onto `httpx2`, the fork of `httpx` that 1.x uses:

```python
import httpx2

class TracingTransport(httpx2.BaseTransport):
    ...
```

The same holds for the inner `httpx.HTTPTransport()` that a wrapper delegates to, for `httpx.Auth` flows, and for annotations on `event_hooks` callables. If a wrapper keeps delegating to an old-`httpx` transport, the SDK is handed `httpx.Response` objects from the old package.